**Uploading a file versus inlining it with `ant`**

The same PDF is written two ways in Anthropic's `ant` CLI, depending on what the argument expects. Inside a structured value, the field holds content, so `data: "@./scan.pdf"` uses the at-sign to pull the file in. When a flag already expects a location on disk, the path stands alone as `./scan.pdf`, with no prefix. An example of such a native path flag is `--file` on `ant files upload`.